An eval win recorded on one model says little, by default, about a different model, since each fails in its own ways. So when a Claude-powered app's tuned artifact is going to be used with several models, the winner of the hill-climb gets one more eval run on each model that the loop did not use. Results are listed separately for every model, and the recommendation waits until they exist. In `/claude-api hillclimb`, this step is the second-model check.